**How an authorization server identifies itself to MCP clients**

An authorization server, the component that issues access tokens for use at an MCP server, can state its identity in every authorization response it returns, successful or failed. The Model Context Protocol authorization specification (2026-07-28) recommends this at SHOULD level, using the `iss` parameter of RFC 9207 Section 2. Once a server does so, telling clients about it is mandatory. The announcement goes in the server's metadata as a value of `true` for the field named `authorization_response_iss_parameter_supported`.